**Moving heavy traffic gradually to Claude Opus 5.6**

A gradual move means shifting a large volume of requests to Claude Opus 5.6 over time instead of in a single switch. The step is stated for the Claude API and for heavy traffic. It holds for any starting model, including Claude Opus 5.5, earlier Opus models, and Claude Sonnet 5 or later. It is separate from testing in a development environment, which comes before you switch production traffic.